A marketing operations lead at an apparel brand, Tomás, sells through Shopify, advertises on Meta and Google, and sends email with Klaviyo. Each platform reports its own figures, and he wants one shared view that credits sales across all of them.

The Polar Analytics plugin for Claude covers his stack by name. According to its marketplace listing, it connects Shopify, Meta, Google, Klaviyo and 45+ other data sources. The data goes into what Polar calls a unified semantic layer, meaning a single layer in which those sources are brought together. Polar lists three things that come with it: validated metrics, custom business rules and cross-platform attribution. The last item speaks most directly to Tomás, since attribution is the assignment of credit for sales, and here it works across platforms. Custom business rules let his brand's own logic be part of the layer.